Personalization text on an Etsy order can be missing, unclear or too long, which matters to a seller who engraves, prints or embroiders names. A skill in the Claude marketplace plugin Order Management for Etsy looks through open orders for those three problems before the seller makes the items. Its name is check-personalization.